**Reference: the 12 tools of the MCP Memory plugin**

MCP Memory, a Claude marketplace plugin made by Mnemoverse (hello@mnemoverse.com), provides 12 tools. Its marketplace page on claude.com gives them in this order:

1. `memory_write`
2. `memory_read`
3. `memory_list_recent`
4. `memory_feedback`
5. `memory_stats`
6. `memory_delete`
7. `memory_delete_domain`
8. `memory_create_room`
9. `memory_invite_to_room`
10. `memory_join_room`
11. `memory_list_rooms`
12. `vault_list`

**Naming pattern.** Eleven of the twelve names begin with the prefix `memory_`. The exception is the last entry, `vault_list`.

**Deletion tools.** Two tools, the sixth and seventh in the list, concern deletion: `memory_delete` and `memory_delete_domain`.

**Room tools.** Four consecutive entries, numbers 8 to 11, are room-related. They are `memory_create_room`, `memory_invite_to_room`, `memory_join_room` and `memory_list_rooms`. Only the last of these uses the plural "rooms" in its name.

**The remainder.** Setting aside the two deletion tools and the four room tools leaves six: `memory_write`, `memory_read`, `memory_list_recent`, `memory_feedback`, `memory_stats` and `vault_list`.

**Three tools with "list" in the name.** These are `memory_list_recent`, `memory_list_rooms` and `vault_list`, and only the second of them belongs to the room group.

**Who stands behind the tools.** The marketplace shows MCP Memory at the Verified developer tier. That tier is applied to plugins whose developers have had their identity verified by Anthropic, and in this case the developer is Mnemoverse.